**Q: Our unattended jobs run with `CLAUDE_CODE_RETRY_WATCHDOG`. When one goes quiet, how can I tell a usage-limit wait from a hang? We use the TypeScript Agent SDK.**

Watch for two signals that version 0.3.280 of the Claude Agent SDK for TypeScript improved for unattended retry, the behavior tied to `CLAUDE_CODE_RETRY_WATCHDOG`. First, a usage-limit wait emits a `rate_limit_event` as it begins, with `rejected` and `resetsAt`, so you learn about the wait at its start. Second, `api_retry` heartbeats continue while sub-agent work waits. A monitor that logs both can recognize a session that is waiting on a limit.